**Q: We run a Claude apps gateway. Can I pull last month's spend broken down by team?**

Yes, if your teams map to identity provider (IdP) groups. Claude Code 2.1.317 (November 3, 2026) added a cost report to the Claude apps gateway admin API:

```
GET /v1/organizations/analytics/cost
```

The report reads past spend over a date range in total, per developer, per day or per IdP group. For the group view, the same version added a daily record of each developer's IdP groups on gateways that have `admin:` set. That record is what the cost report groups by, and it is kept for the period in `admin.identity_retention_days`. Check both settings before relying on a per-group breakdown of an older date range.